`workspace_id` is the path parameter of Create Workspace Member, the beta organization endpoint in the Claude API that adds a user to a Workspace. It is a string holding the ID of the Workspace that receives the new member. The value belongs in the URL, between `workspaces/` and `/members`, and is not a field of the JSON request body:

```
POST /v1/organizations/workspaces/wrkspc_01AbCdEfGhJkLmNpQrStUvWx/members
```